Haiku, Sonnet, Opus, Fable and Mythos executors have exactly two advisors in common across all of their compatibility lists: Claude Mythos 5.2 (`claude-mythos-5-2`) and Claude Fable 5.2 (`claude-fable-5-2`). The overlap cannot be larger, since a Fable 5.2 or Mythos 5.2 executor accepts nothing else. In the Messages API's beta advisor tool, the executor runs the task and the advisor guides it. This Python definition forms a valid pair with any listed executor:

```python
tools = [
    {
        "type": "advisor_20260301",
        "name": "advisor",
        "model": "claude-fable-5-2",
    }
]
```